Claude for Outlook gets Microsoft Purview sensitivity labels from two places: Microsoft Graph for a received email, and Outlook itself for a draft. Under sensitivity label blocking, available on Enterprise plans, "Claude is unavailable for this email" means the email or draft has a blocked label, and the user can select another email or ask the admin. A label change on a draft normally shows in the task pane at once. If it does not, Claude reads the label again the next time the user acts in the pane.